**I build sites for a living and always look for the paywall first. With WeInc's Copy Any Design, what's free and what's paid?**

The free part covers making the copy and publishing it on its weinc.app address. You need a WeInc account to use the Copy Any Design plugin, and creating that account is free as well. WeInc's listing places two things in a paid WeInc plan: putting the site on your own domain, and removing the WeInc badge. In practice, a site can go live at no cost on weinc.app with the badge in place, and taking the badge off or moving to your own domain is where the paid plan applies.